**Q: `sdk->initialize(initParams)` returns 7 in my Zoom Video SDK Linux app. My domain is set to "zoom.us", so I assume the domain is fine and the problem is somewhere else?**

The domain is not fine. It must be `"https://zoom.us"`, including the protocol, and plain `"zoom.us"` causes error 7. Code 7 is named Invalid_Parameter, and the Linux troubleshooting guide in the Zoom plugin, a partner-built Claude plugin in anthropics/knowledge-work-plugins, lists three conditions under which `sdk->initialize(initParams)` returns it:

1. The domain is wrong.
2. PulseAudio is not running, and headless Linux requires PulseAudio.
3. The file `~/.config/zoomus.conf` is missing.

Change the domain first. If initialization still returns 7 afterwards, check that PulseAudio is running and that `~/.config/zoomus.conf` exists.